**Q: How many fields does it take to describe an Entra tenant to Anthropic, and must I paste in signing keys?**

This example federation issuer for v2.0 tokens uses four fields and no pasted keys:

```json
{
  "name": "azure-prod-tenant",
  "issuer_url": "https://login.microsoftonline.com/<TENANT_ID>/v2.0",
  "jwks": { "type": "discovery" },
  "max_jwt_lifetime_seconds": 86400
}
```

A federation issuer is the record that registers your Microsoft Entra tenant for Workload Identity Federation with the Claude API. Discovery mode works because Entra publishes an OpenID Connect (OIDC) discovery document at the tenant-specific issuer URL. The `86400` accommodates Azure managed identity tokens, which span up to 24 hours, though it also keeps a leaked token exchangeable longer. Every Entra tenant you federate requires an issuer record of its own.